After signing in through the browser, a developer at a ticketing company can see the concert team's resources but nothing from the sports team's workspace. She expected one login to cover both.

A token from an `ant` CLI interactive sign-in is scoped to one workspace at most, and the CLI sees only resources that belong to it. To work in several workspaces, she signs in to each under its own named profile (the slot where the CLI stores a sign-in) and switches between them:

```bash
# Pick the sports workspace in the browser:
ant auth login --profile other-ws

# Or skip the picker:
ant auth login --profile other-ws --workspace-id wrkspc_01...
```

The sign-in creates `other-ws` if it doesn't exist and makes it the active profile. `ant profile activate default` returns her to the first workspace, and `ant --profile other-ws models list` uses the second for one command.